Rampify's listing in the Claude marketplace names the tools that this SEO and AI search visibility plugin provides. They include `crawl_site`, `generate_meta`, `generate_schema`, `generate_description` and `derive_keyword_clusters`. The creation tools are `create_campaign`, `create_content_spec`, `create_feature_spec`, `create_keyword_cluster`, `create_product`, `create_project`, `create_spec_criterion`, `create_spec_task` and `create_tracked_link`. The deletion tools are `delete_keyword_cluster`, `delete_product`, `delete_spec_criterion` and `delete_spec_task`.